**Notion rich-text limits**

Rich text in the Notion API, an array of objects that carry text, links and equations, has four size limits listed by the notion-api skill in the anthropics/claude-tag-plugins repository. Each `text.content` may be at most 2000 characters, and the same 2000-character maximum applies to each `text.link.url`. Each `equation.expression` may be at most 1000 characters. A `rich_text` array is capped at 100 items.